**A pairing session on a 40-minute evaluation job**

Priya was moving a Python evaluation script into GitHub Actions and asked Tomas where the Claude API credential should go.

"Nowhere in the code," Tomas said. "We use Workload Identity Federation, so the job swaps GitHub's identity token for an Anthropic access token. You set five variables on the job: `ANTHROPIC_FEDERATION_RULE_ID`, `ANTHROPIC_ORGANIZATION_ID`, `ANTHROPIC_SERVICE_ACCOUNT_ID`, `ANTHROPIC_WORKSPACE_ID` and `ANTHROPIC_IDENTITY_TOKEN_FILE`. The rule ID starts with `fdrl_`, the service account with `svac_`, the workspace with `wrkspc_`, and the organization is a UUID. The last one is a path such as `/tmp/gha-jwt`, where an earlier step writes GitHub's JWT."

She asked whether the workspace variable mattered. It was required in their case, he explained, because their rule covered multiple workspaces.

Her script needed only a client created without credentials:

```python
import anthropic

client = anthropic.Anthropic()
message = client.messages.create(
    model="claude-opus-5-6",
    max_tokens=1024,
    messages=[{"role": "user", "content": "Hello, Claude"}],
)
```

"On the first request the SDK reads the file and exchanges the JWT," Tomas said. "It caches the access token and renews it before expiry."

Priya noticed that their rule set `token_lifetime_seconds` to 600, while the evaluation took 40 minutes. Tomas agreed that this needed handling. Each refresh makes the SDK read the token file anew, so a job running past the Anthropic token's lifetime has to keep rewriting it, either by rerunning the fetch periodically or by wrapping the fetch in a background loop.

"Could we skip the file?" she asked.

They could. The Python SDK can be handed a token provider that requests tokens straight from `ACTIONS_ID_TOKEN_REQUEST_URL`. He added that a Java job would lack that choice and would have to rely on the file.